A Claude Code slash command can be nothing more than a prompt in a Markdown file, because none of its metadata is required. When an author does want to attach settings, such as a summary for `/help`, a list of usable tools, a model choice or a hint about arguments, those go above the prompt as `description`, `allowed-tools`, `model` and `argument-hint`, enclosed by `---` lines. This opening block is the YAML frontmatter, and any of its fields may be left out.

```markdown
---
description: Fix issue by number
argument-hint: [issue-number]
---

Fix issue #$1...
```